`COLORS` and `FONT` are the style constants at the top of the component code in the S&P Global tear-sheet skill (GitHub repository anthropics/financial-services). `FONT` is set to Arial, and `COLORS` holds seven hex values, written without a leading hash sign, covering the primary and accent colors, table fills and borders, header text and footer text.

```javascript
const COLORS = {
  PRIMARY: "1F3864",
  ACCENT: "2E75B6",
  TABLE_HEADER_FILL: "D6E4F0",
  TABLE_ALT_ROW: "F2F2F2",
  TABLE_BORDER: "CCCCCC",
  HEADER_TEXT: "FFFFFF",
  FOOTER_TEXT: "666666",
};

const FONT = "Arial";
```